An associate rolling out several legal plugins for his team notices that his firm's size was asked for only once, while questions about house style belong to each plugin. He wants to know where the line falls.

The legal-builder-hub cold-start interview, in Anthropic's claude-for-legal repository, spells out the split. The shared file `~/.claude/plugins/config/claude-for-legal/company-profile.md` holds the company questions: practice setting, company name, industry, what the company sells, size, jurisdictions, regulators, risk appetite and escalation names. If that profile exists, the interview says these should not be re-asked.

Plugin-specific questions stay per-plugin. The examples it gives are playbook positions, review framework, house style and supervision model. Size therefore lives in the shared profile and is answered once, whereas house style stays with the individual plugin that asks for it.